An agent that decides its whole route up front may keep walking it even when a lookup reveals something that should change course. Imagine a purchasing agent on Claude Sonnet 5.5 whose choice of the next record depends on the sales figures in the first one. It benefits from reasoning again once those figures arrive, so that the plan reflects them. Claude Platform provides this through interleaved thinking, which is thinking that happens between tool calls.